`anthropic.request` and the `extra_` options solve two different problems in the Anthropic Ruby SDK. The method calls an undocumented endpoint and keeps the client's authentication and retries. The options `extra_query`, `extra_body` and `extra_headers`, passed under `request_options:`, add parameters to a request; they override same-named documented parameters and are meant for trusted input only.

```ruby
anthropic = Anthropic::Client.new
response = anthropic.request(
  method: :post,
  path: '/undocumented/endpoint',
  query: {"dog": "woof"},
  headers: {"useful-header": "interesting-value"},
  body: {"hello": "world"}
)
```